Acceptance criteria, in the agent playbook from Anthropic's forward deployed engineering (FDE) team, are the bar an agent must meet before going live. They are designed in Phase 2, and evidence against them is gathered in Phase 3. The playbook says that agreeing them early, with the right stakeholders, pays off at go-live sign-off in Phase 4. As the December 2026 article on the playbook puts it, "The approvers are confirming a bar they set with evidence they asked for."